`GET /v1/compliance/transparency_log/consistency` has a fixed end point for its proofs: the latest published checkpoint of the Access Transparency transparency log (beta). A checkpoint is the short signed statement that commits to all log entries so far. You choose only the starting size, through `from`. The Compliance API never serves historical checkpoints, so storing the ones you are served is your side of the arrangement.